**Giving Claude access to Outlook, OneDrive, SharePoint, and Teams on third-party inference**

An organization that runs Claude Desktop on third-party inference may want Claude to read its mail and calendar in Outlook, along with content in OneDrive, SharePoint, and Teams. That access comes from a connector registered in the Microsoft Entra tenant that the organization owns. Administrators pick between a service that Anthropic hosts, called the remote Microsoft 365 connector, and one that ships inside the desktop app, called the local Microsoft 365 connector.